**Q: I've done estate planning for years, and I'd assume that asking Claude about a client's Wealth.com estate or tax record gets me numbers I can't trace to anything. True?**

A: Not according to Wealth.com. Its statement on Anthropic's Claude for Financial Advisors page says, "Inside Claude, that record can answer questions directly, with every figure tracing back to the source document that produced it." The record in question is Wealth.com itself, which the company says advisors already trust as the system of record for the estate and tax positions their clients actually have. Wealth.com explains the emphasis on traceability by calling estate and tax the layers of a client's plan that have to be exact.